The field named `processed_at` appears on every event of a Claude Managed Agents session stream. Its value is an ISO 8601 timestamp, set at the point the event finishes processing. Events that the client sends, such as `user.message` and `user.interrupt`, can also carry `null` in this field, which means the event is still queued behind earlier events. The timestamp is filled in once the agent processes the event. Three client-sent types never show the `null` state, because they are processed on receipt: `user.define_outcome`, `user.custom_tool_result` and `user.tool_result`.